Suppose your Google Cloud bucket has gone quiet after its last workspace left Enterprise Frontier Safeguards (EFS, in beta). It's too early to lock Anthropic out, because expired objects still need deleting and stored ones may still need reading. Disabling the key wouldn't lock Anthropic out anyway: listing and deleting keep working for its accounts. What ends the access is removal of Anthropic's grants on the customer-owned storage bucket, and that step waits for your Anthropic account team to say that Anthropic no longer uses the bucket.